**Q: I assumed the api-documenter subagent in claude-automation-recommender only gets suggested if a project already has an OpenAPI file. Is that so?**

No, an existing `openapi.yaml` or `swagger.json` is only one of four signals. The claude-automation-recommender skill, part of Anthropic's claude-code-setup plugin, also recommends api-documenter when it finds REST endpoints such as Express routes or FastAPI paths, a GraphQL schema in `.graphql` files, or routes that have no docs.

Like the other subagents, api-documenter is a specialized Claude instance with its own context window and tool access. Its job is API documentation: it generates OpenAPI specs and endpoint documentation. The template assigns it the sonnet model and the tools Read, Write, Grep and Glob.